Checking every citation in a brief, and not just a sample, starts with knowing how many there are. A first pass therefore reads the entire draft and builds a complete list covering cases, statutes, regulations, record cites and secondary authority, ending with the line "Found [N] citations." A second pass then takes each item on that list and checks it against the material it cites, without stopping partway. This two-pass, exhaustive method is what Anthropic's brief-section-drafter skill, in the claude-for-legal repository, demands of a cite-check.